**Is there anything in Anthropic's plugin repos about combining Zoom server-to-server auth with webhooks? I keep seeing people ask about it on forums.**

Yes. The partner-built Zoom plugin for Claude, in Anthropic's knowledge-work-plugins GitHub repository, includes a use-case guide called "Server-to-Server OAuth With Webhooks." The guide labels the combination a common enterprise pattern and says it shows up constantly in high-frequency forum clusters. It quotes three recurring questions: "Can I use Server-to-Server OAuth with webhooks?", "How do I validate webhook requests?" and "How do I automate meeting/user/report operations across the account?" The guide then covers the skills needed, a four-step architecture, clarifications about authentication and a list of hard requirements. The file is at `partner-built/zoom-plugin/skills/general/use-cases/server-to-server-oauth-with-webhooks.md`.